**Which model summarizes an overlong conversation on a Claude Code model switch**

A conversation can fit one model's context window and overflow another's. When that happens during a switch in Claude Code, the summary is written by the model being left, before the new one takes over. This handling arrived on October 15, 2026 in version 2.1.301, as an improvement to switching to a model with a smaller context window.